"Other" is a choice that the AskUserQuestion tool provides automatically. According to the command-development skill in Anthropic's plugin-dev plugin, users can always select it to give custom input. AskUserQuestion is the tool through which a Claude Code slash command asks questions with listed options, and "Other" is available in addition to whatever the command's author placed in the `options` array.